An event-planning research agent works until it uses up its allowance of second opinions. The next request, sent without the planning tool, fails with a 400 error. The agent uses the advisor tool (beta, type `advisor_20260301`) on the Claude Messages API, where an executor model consults a higher-intelligence advisor model, and it returns earlier thinking blocks with each turn.

That combination can cause the failure: taking the advisor tool out of `tools` partway through a conversation can return a 400 error when earlier thinking blocks are included in the request. The remedy is to set `prefix_mismatch_behavior` to `"drop_block"`. Removing the tool is still the right way to enforce a conversation-level budget after counting calls client-side, and the developer has no need to strip `advisor_tool_result` blocks from the history to do it.